**Trying to speed up responses by capping output**

A developer who wants faster Claude API responses may be tempted to lower the per-response token ceiling until replies come back sooner. That ceiling is enforced by the API without the model seeing it, and a stop that fires costs an answer. The setting in question is `max_tokens`, and its proper job is to act as a last-resort safety stop. Where latency guidance mentions it as a limit on output, use it in that role only, never as a dial for trimming seconds.